# Decision guide: which Managed Agents event answers your question?

A Claude Managed Agents session (beta, Claude API) records many event types, retrievable through `GET /v1/sessions/{session_id}/events`. Pick the type by the question you are asking, and pass it in the `types[]` filter.

**How many tokens did one model call use, and did it fail?** Choose `span.model_request_end`, emitted on completion of a model request. Read `model_usage` for that request's tokens, `is_error` (boolean or null) for failure and `processed_at` for the completion time. `model_request_start_id` links back to the `span.model_request_start` event.

**What is a given thread doing?** Use the thread status family. `session.thread_status_running` means execution began, and `session.thread_status_idle` means the thread yielded to wait for input. `session.thread_status_rescheduled` signals an automatic retry after a transient error, while `session.thread_status_terminated` marks a thread that takes no more input. Identify the thread by `session_thread_id` (its public `sthr_` ID) and `agent_name`.

**Can a child thread's status be seen from the primary stream?** Yes. These events go to the thread's own stream, and those of child threads are cross-posted to the primary one.

**Did the tools or MCP servers change?** Look for `agent` in `session.updated`. It is included only after a change to tools or mcp_servers, and it gives the whole materialised configuration instead of a diff.

**Was the budget removed?** A `session.updated` event whose `budget` is null says so. A non-null value is the newly set or replaced budget, and no `budget` field means it did not change.

**Was metadata cleared?** `session.updated` cannot confirm this through `metadata`. The field, holding the full bag, appears only when an update set non-empty metadata. Clearing it to empty and leaving it alone both omit the field.